**How to check Claude Tag's work, following two Anthropic examples**

With Claude Tag, a person tags @Claude in a thread of a chat tool like Slack, as they would a colleague, and Claude picks up the conversation's context, does the task, and replies in that thread. The steps below come from cases Anthropic published on August 28, 2026.

1. **Ask directly about accuracy.** Hema Thanki of product marketing, holding a draft of customer collateral, wrote: "@Claude, is everything in this doc factual and correct?" Claude sorted the claims into two groups, those verified against public documentation and those that were its own framing. It flagged the second group for product-lead sign-off.

2. **Provide authoritative material.** Once Thanki supplied two official resources, Claude rewrote one section to follow their approved wording.

3. **Look at what context Claude received.** A truncated Slack thread had skewed the framing of Thanki's draft. She spotted this and pasted in the fuller context.

4. **Request a second pass on large compilations.** Steph Soderborg of product strategy and operations had Claude read every Slack channel covering incident, escalation, support, and product-feedback for problems enterprise customers had reported the previous week. Its write-up arrived in roughly 50 minutes, arranged by product area, with 23 open and 14 resolved issues drawn from about 120 raw findings, each summarized and linked to its source thread. When she asked Claude to check its work, 15 more issues surfaced.

In Anthropic's account, Thanki's time went to tasks needing human judgment, namely challenging accuracy, supplying sources, and choosing what to include, in place of hours of research and drafting.